**Our network team put a gateway in front of the Claude API, and it needs its own header. I set something up for `ant`, but how can I confirm the header really goes out?**

Run the command with `--debug`, which prints the full HTTP request and response to stderr, headers included, with API keys redacted. The setting for your situation is the `ANTHROPIC_CUSTOM_HEADERS` environment variable, which holds one `Name: value` line per header and needs the latest version of `ant`. A proxy or gateway that requires a header is a typical use for it.

```bash
ANTHROPIC_CUSTOM_HEADERS="X-Team: docs" ant --debug models list
```

One platform is excluded. On Claude Models on Google Cloud (Anthropic managed), the CLI ignores the variable, so custom headers aren't available there.